**Q: "Control plane" and "data plane" keep coming up when my team discusses Claude Managed Agents. What do those terms cover, and who is supposed to own each?**

They divide the work by kind. The control plane is creating and updating agents and environments. The data plane is running sessions against an agent ID that you stored earlier.

The recommended ownership follows that line. Anthropic's `ant` CLI takes the control plane: agents and environments are defined in version-controlled files, and `ant apply` syncs them. Your application takes the data plane, which in the Python SDK means calling `client.beta.sessions.create` with the saved agent ID. Calls such as `client.beta.agents.create` remain available when you must provision programmatically, but they belong in setup and stay out of the request path.